**Note to a teammate editing their first Agent Skill**

You asked what to look for when you edit the text of an Agent Skill, the `SKILL.md` instructions that Claude loads when a task calls for them. Here is the order I follow.

I begin with the `description` in the frontmatter and ask two questions of it. Does it tell what the Skill does? Does it tell when the Skill should be used? It needs both answers, in specific language that includes the key terms for the task.

Next I read the body for vocabulary. If the opening calls something a "field" and a later paragraph calls it a "box", I pick one word and keep it throughout. Abstract examples get replaced with concrete ones, such as a real input and the result it should produce. A workflow buried in a paragraph gets rewritten as clear steps.

After that I search for statements that depend on the date. Time-sensitive information either comes out or moves into an "old patterns" section.

One wording fix prevents an actual error. If the Skill uses an MCP (Model Context Protocol) tool and gives only the bare tool name, say `bigquery_schema`, Claude might be unable to find it, especially where several MCP servers are available. The symptom is "tool not found". Adding the server prefix, as in `BigQuery:bigquery_schema`, avoids it.

Editing does not finish the job. Before we share the Skill, try it in real usage scenarios in addition to the evaluations. Team feedback should be incorporated where that applies, and it does apply to us, so fold in the comments you get from the group.